A product manager at a language-learning app has a mixed to-do list. She needs to see where users abandon the subscription flow, check what is happening on the site right now after a launch, and add a new way of grouping visitors.

All three tasks fall under the `google-analytics` skill, part of the Google Analytics by Markifact plugin in the Claude marketplace. The skill is for working with Google Analytics 4 (GA4) through Markifact. On the reading side, its description lists GA4 reports, funnels, real-time data and tracking audits. On the editing side, it lists changes to key events, custom dimensions and metrics, audiences and data streams. Her list maps to funnels, real-time data and an audience change, and the plugin's listing says every change waits for her approval.